The advisor in Claude Managed Agents (beta) is consulted by the session's primary thread and by no other. It is not a roster agent, that is, not one of the agents a coordinator delegates to. The coordinator's `list_agents` tool does not show it, `send_to_agent` cannot reach it, and agents on the roster have no ability to consult it.